A device that wants to know whether a permission prompt is blocking in the Claude desktop app tests `waiting > 0`. Testing `running > 0` reveals that at least one session is generating, and `total == 0` shows that no session is open. For a small screen, `msg` supplies a one-line summary such as `"approve: Bash"`, while `entries` lists recent transcript lines such as `"10:42 git push"`, newest first and capped to a few. All five fields (`total`, `running`, `waiting`, `msg`, `entries`) arrive in the heartbeat snapshot of the Hardware Buddy BLE Protocol.